Weekly gross revenue, refunds and net revenue, compared with the previous period, can be pulled into Claude from Stripe, PayPal, Braintree, Chargebee, QuickBooks or Xero. Windsor.ai's plugin Windsor.ai for Finance supplies this comparison through the following command:

```
/revenue-report
```